**Doesn't the auth token win if I also have an API key exported?**

*My shell profile always exports `ANTHROPIC_API_KEY`. For Enterprise Frontier Safeguards customer-owned storage work in the Python SDK, I added `ANTHROPIC_AUTH_TOKEN` too, assuming the token takes priority. Is that fine?*

The priority runs the other way. With both variables set, the Python SDK sends the API key, and your access token isn't used. The other Anthropic SDKs and the `ant` CLI behave the same way.

Admin API requests for customer-owned storage in Enterprise Frontier Safeguards (EFS, in beta) need an access token with the `org:admin` scope, so clear the key in the shell where you run them:

```bash
unset ANTHROPIC_API_KEY
```

Since your profile exports the key, each new shell will have it again, so repeat the `unset` there.